**In other APIs I've used, zero means "no limit". I set `tool_result_max_bytes=0` on a Claude Compliance API transcript request and got a 400. How do I lift the cap?**

Use `-1`. On the remote session messages endpoint (Claude Enterprise organizations only), `0` returns 400 Bad Request, while `-1` requests the server maximum. That maximum is still a limit, about 1 MiB for each string.

Two parameters control how many bytes of each tool block come back: `tool_use_input_max_bytes` for tool call inputs and `tool_result_max_bytes` for tool results. Each defaults to 10,000 bytes. This request raises both:

```bash
curl --fail-with-body -sS -G \
  "https://api.anthropic.com/v1/compliance/apps/sessions/remote/cse_01WpQrStUvXyZaBcDeFgHjK6/messages" \
  -H "x-api-key: $ANTHROPIC_COMPLIANCE_ACCESS_KEY" \
  -H "anthropic-version: 2026-10-21" \
  --data-urlencode "tool_use_input_max_bytes=-1" \
  --data-urlencode "tool_result_max_bytes=-1"
```